**Q: I signed in to my `notion` server in one project, and another project asks me to sign in again. There's also a warning about a conflict. Are these related?**

They are. You've defined the same MCP server name in more than one scope (local, project, or user) with different endpoints, and Claude Code warns about that in `claude mcp list` output and in `/mcp`. OAuth sign-ins are stored per endpoint, so a project where a different definition loads needs its own sign-in.

Keep the endpoint you want and remove the others by scope:

```bash
claude mcp remove <name> --scope <scope>
```

The warning quotes each scope's endpoint as written, with `${VAR}` references unexpanded, so a resolved value such as an API key never appears in it.